Picture a backup of self-hosted Claude Managed Agents taken on Monday. On Tuesday you revoke one worker's environment key, and on Wednesday you create a key for another worker. Restoring Monday's backup undoes both actions: the revoked key authenticates again and the new key is gone. Environment keys are what workers authenticate with, and a restore rolls them back along with the other records. The tool that corrects this is `cma-server-admin`. Inspect the current state with `list-keys`, repeat Tuesday's revocation with `revoke-key`, and replace Wednesday's key with `mint-key`.